**If I put `max_age=300` on a Claude sign-in request, can I trust that the user logged in during the past five minutes?**

You can't rely on it. When signing in with Claude (beta), the `max_age` parameter doesn't make the person sign in to Claude again, and neither does `prompt=login`. Sending either one is no evidence of a fresh login.

The information you want is in the `auth_time` claim, which tells you when the person last signed in. Request the `openid` scope so that your app receives an ID token, read `auth_time`, and make the five-minute comparison in your own code.